**Argument order when reviewing a PR with one-run trust in Claude Code**

To review pull request 1234 while trusting the folder for that run, the PR number goes first: `claude ultrareview 1234 --trust-workspace`. A base branch belongs in the same position. Placing the number after the flag fails with exit code 1 and ``Ultrareview did not start: `--trust-workspace` takes no value``. Writing `false` after it fails the same way, so the way to withhold trust is to omit `--trust-workspace` entirely. Versions before v2.1.309 didn't accept the flag, and it is meant only for code you trust.